The 500 Internal Server Error status in the Compliance API covers two kinds of failure, and the `x-should-retry` response header separates them. When the header reads `x-should-retry: false`, the failure is deterministic, so the client should stop: each new attempt fails identically. A 500 that arrives without that header is transient. Send the request again with exponential backoff, waiting 1 second at first and doubling each wait up to a maximum of 60 seconds.